For months a film-festival programming tool confined its agent to three distributor sites through a host list on the environment. Last week the team opened up the sandbox's network, and the agent began quoting random review blogs.

In Claude Managed Agents, an environment's `allowed_hosts` limits `web_search` and `web_fetch` only under `limited` networking. Under `unrestricted` networking the environment places no limit on them, which explains the change.

A restriction that must survive any environment choice belongs on the tool. An `allowed_domains` or `blocked_domains` list on the tool's entry in the `configs` array of `agent_toolset_20260401` applies whatever the environment:

```json
{
  "type": "web_search",
  "name": "web_search",
  "enabled": true,
  "allowed_domains": ["example.com", "example.org", "example.net"]
}
```

If the agent also reads pages, `web_fetch` needs a list on its own entry.